**Can an integration ignore a bad scan result?**

An integration that publishes plugins may want to skip its scan handling when scanning is disabled. It cannot learn that setting from the Plugins API, because no field exposes it. The safe rule is to assume that every result besides `pass` and `warn` blocks the version. Going ahead is reasonable only when you already know content scanning is off, since a scan then normally blocks nothing. The result stays stored, and it takes effect from the moment someone enables content scanning.